A peer tutor is showing a 1L what to do with a finished Property deck: practice it, look through it, or find out where he is struggling. The flashcards skill in the law-student plugin (anthropics/claude-for-legal) has a flag for each.

`--drill` prioritizes cards that are due along with new ones. For each card it shows the question, waits for his answer, reveals the answer, takes his self-assessment, and updates the card's bucket and next review date. A bucket is the card's stage: new, learning, review or mastered.

`--review` lets him browse the deck grouped by bucket.

`--stats` gives a progress snapshot and flags stuck cards for verbal drill, which the plugin handles through `/law-student:socratic-drill`.

All three flags follow `/law-student:flashcards` and the subject name.